**Which Claude models charge $8 in and $40 out?**

A rate of $8 USD per million input tokens with $40 USD per million output tokens belongs to Claude Fable 5.2 and to Claude Mythos 5.2, the latter being for verified organizations. Consider a run of 2 million input tokens and half a million output tokens. It comes to $36 USD at those rates. On Claude Fable 5 or Claude Mythos 5, which bill $10 USD and $50 USD per million, the same token counts come to $45 USD.